**Q: New to building agents on Claude. I keep seeing `memory_store` in responses. What is that, and is it tied to one conversation?**

In the Claude API, a `memory_store` is a named container for agent memories. Its scope is a workspace, so it is defined at the workspace level and not inside one conversation. To let an agent use a store, you attach it to a session through `resources[]`, and it shows up as a directory that the agent can read from and write to.

Memory stores are a beta feature. In API responses a store is represented by a `BetaManagedAgentsMemoryStore` object whose `type` is `"memory_store"`, and store IDs look like `memstore_...`.